**Do I have to know which type of Claude artifact I want before I ask? I need an intake form and I'm not sure what category that falls under.**

No. You have two options: name the kind of artifact in your request, or describe the work and let Claude pick the kind that fits the task. Claude has named kinds of artifacts for common work such as documents, presentations and designs. When a job fits none of those, the right choice is a custom artifact, which is an interactive page that Claude builds from scratch for your request. An intake form belongs in that group, as does an interactive tool, so you could ask for a custom artifact directly or simply explain what the form is for.